**sentry-autofix: two Sentry authorizations**

Setting up the sentry-autofix quickstart, a Claude Managed Agents example, means authorizing Sentry twice, because two clients hold separate credentials. One client is Sentry's plugin for Claude Code, used in the setup conversation. The other is the Anthropic vault that serves sessions started by a webhook. If Claude reports the plugin's `sentry` server as unauthenticated, run `/mcp` inside Claude Code and sign in. Claude Code owns that OAuth session and doesn't share it.